Claude for Manufacturing, Anthropic's plugin for manufacturers, has processes for buyers and for plant managers. A buyer who is sourcing from another supplier can have Claude prepare the request for quotes and then compare the bids that come back. A plant manager can have Claude compile production data into one report. That report shows output against target, equipment downtime, and what the downtime and missed output cost.